A trunk build that hasn't failed yet is no evidence of health while it is still running, so a busy merge period can't be dismissed until that build completes. Once the latest trunk build has finished green and the commit rate is high, the situation counts as a wave rather than an incident, and the triager reports that and goes no further. Anthropic's On-Call Kit sets out this rule as the "Merge wave check" in its fictional worked example `skills/triage/references/merge-queue.md`.